Local sessions are the only place where a group's model limits take effect in Claude Code. Outside them, the model limits in a group's configuration do not apply. This condition is part of group-based Claude Code settings, through which Owners on Enterprise plans assign separate server-managed settings to each group rather than one configuration for everyone.